**`RateLimitError` and `AuthenticationError` in a bad-JSON handler**

`RateLimitError` and `AuthenticationError` are examples of the Claude SDKs' typed API errors. They must pass through any handler written for unparseable tool input, which can occur when `eager_input_streaming` streams a tool's parameters without Claude API validation. The handler catches the JSON parse error only (`ValueError` in the Python SDK) and rethrows typed API errors, so a rate-limit or auth failure is not mistaken for bad JSON. It also caps its retries.